**What does `fallback_has_prefill_claim: true` let me do on a retry?**

*Claude refused partway through and this field is `true`. Am I forced to continue the partial answer, or can I just resend my request?*

Usually you can do either. The field belongs to the Claude API's fallback credit beta, in which a refusal's token is redeemed by a retry on a fallback model. A value of `true` means that the retry can continue the refused response. The unchanged request redeems the token as well, with one exception: if server tools or MCP tools ran before the refusal, resending the request unchanged doesn't redeem it.

Handle the missing case separately in your code. On some cloud platforms, `fallback_has_prefill_claim` can be absent even though `fallback_credit_token` has a value.